Asking Claude to learn where an organization keeps everything is a way to begin for someone who hasn't worked with Claude before. An operations lead at a nonprofit starts exactly this way, and the drafting work on a grant report comes only weeks later. Her story is the worked example in "Claude for nonprofits in action: getting started," a tutorial on Claude Academy.